**`attack_paths` in `patches.json`**

`attack_paths` is the field of a `patches.json` unit, in the Claude Security plugin for Claude Code, that lists the attack paths reported by a fresh `scan-researcher` agent. Each item is `{kind, text}`. The `kind` is `opened` when the change itself opened the path, `still_reachable` when the finding's exploit works by another route, and `set_aside` when the path is pre-existing and unrelated to the finding. On a unit with status `patch_written` the field is required, and it is written as `[]` when nothing was reported.